About 73,600 hours a month are saved for customers through auto-generated receipts and expense documentation, with 60% of expenses automated, according to Anthropic's case study on Brex and its use of Claude in Amazon Bedrock. Those numbers appear in the study alongside higher headline figures: 75% of expense transactions automated and 169,000 hours per month saved on expenses and accounting.